**How `drop_block_probe.py` authenticates**

`drop_block_probe.py`, the Python probe for the preserved-thinking check on models such as Claude Fable 5.2, calls `/v1/messages` on the Claude API and reads its credential from one of two variables. `ANTHROPIC_API_KEY` is sent as `x-api-key`. `ANTHROPIC_AUTH_TOKEN` is sent as a bearer token. When both are set, the probe sends only the token.

```text
ANTHROPIC_API_KEY     -> x-api-key
ANTHROPIC_AUTH_TOKEN  -> bearer token (the only one sent when both are set)
```